**Q: The Claude Code background supervisor has stopped responding. I'm reluctant to stop it, because I figure that kills all my background sessions with no way around it. True?**

Only if you omit one flag. `claude daemon stop --any` is the command for recovering from an unresponsive supervisor (the process that hosts background sessions), and on its own it stops both the supervisor and the sessions it hosts. Add `--keep-workers` and the background sessions stay running for the next supervisor to reconnect to:

```bash
claude daemon stop --any --keep-workers
```

The `--any` flag confirms that you are stopping an on-demand supervisor, which is the default kind. To stop the sessions as well, run:

```bash
claude daemon stop --any
```